Anthropic's single-agent-loop-kit either folds a subagent into the main agent as a skill and tools, or keeps it and calls it as a tool. The Tamberwick Home support-desk example documents both cases with two real runs of its `RUNBOOK.md`, covering plan, results, traces and the diff. The subagent-as-tool run is filed under `as-tool/`. Readers are told to finish the audit first and only then open the directory that contains these runs, `example-run/`.